**Is there a built-in way to walk through every result of a list endpoint in Rust, or must I request page after page by hand?**

It's built in. In the Anthropic Rust SDK for the Claude API (in beta), how you finish a `list()` call decides what you get. Ending it with `.await` returns a single page and nothing more, which is easy to mistake for the full set.

Replace that `.await` with `.auto_pager()` and the SDK takes over fetching all the pages. You then loop on `try_next().await?` to consume the results. Use the plain `.await` form only when one page is all you want.